Forgetting a memory store when creating a Claude Managed Agents session cannot be fixed with `resources.add()`, which does not add memory stores to an existing session. The store has to be named in the create request. It goes in the same place as any files or GitHub repositories that the container should have at startup: the optional `resources` array passed to `client.beta.sessions.create()`.